Skills in Claude Managed Agents are filesystem-based, on-demand expertise. They come in through the agent's `skills[]` array or through a mounted GitHub repository. Each `skills[]` entry has a `type` (`anthropic` or `custom`), a `skill_id` and an optional `version`, which can be pinned and otherwise defaults to `latest`. The prebuilt Anthropic skills cover document tasks and use the short names `xlsx`, `docx`, `pptx` and `pdf` as `skill_id`. A session is limited to 500 skills, deduplicated across all agents in a multiagent session. More skills slow the sandbox start, so only the ones the agent needs should be attached.